**Q: New to tool loops here. On Claude Fable 5.2 my assistant turns contain `thinking` blocks, some with nothing in them. Can I strip those out before returning tool results?**

Leave them in. In a tool-use loop on Claude Fable 5.2, every `thinking` block goes back exactly as received, together with the tool results, and that includes the empty ones.

If your code came from Claude Opus 4.8, check how it reads replies too. Claude Fable 5.2 can place `thinking` blocks ahead of `text` blocks, so the first block isn't guaranteed to be the answer and `content[0].text` is no longer a safe read. Filter on each block's `type`. In Python, where `content` is the response's list of blocks:

```python
texts = [block.text for block in content if block.type == "text"]
```

Use that filter for display only, and keep the full list for the next request.